# Troubleshooting `prompts/list` results in MCP clients and gateways

These entries apply to Model Context Protocol (MCP) version 2026-07-28, where a `prompts/list` result carries `resultType`, `ttlMs` and `cacheScope`.

**A caller with one access token receives the list cached for another token.**
Check `cacheScope` on the stored response. If it reads `"private"`, the cache is at fault. Such a response MAY be stored and reused only inside the same authorization context, and caches MUST NOT be shared between contexts. A different access token calls for a different cache.

**A shared gateway never reuses a list between callers.**
Nothing is broken, because caching is permitted and not demanded. When the value is `"public"`, the server has declared the response free of user-specific data, so any client or intermediary, including a shared gateway or caching proxy, MAY cache it and serve it across authorization contexts.

**The client asks for the list every time it needs it.**
Look at `ttlMs`, a duration in milliseconds. With a value of 0 this behavior is allowed: the response SHOULD count as stale at once, and the client MAY re-fetch on every use. With a positive value, the client SHOULD consider the result fresh for that number of milliseconds after the response arrived.

**The parser rejects a result that has no `resultType`.**
Clients use this field to work out how to parse the result object. Servers on earlier protocol versions do not include it, and a client MUST then treat the missing value as `"complete"`. If the server implements 2026-07-28, the omission is a server bug, because such servers MUST include the field.